"Do I have to make a folder called memories at the root of my server?" Kenji asked. His customer-support agent built on Claude kept naming notes such as `/memories/rules.md`, but his team stores everything else in a database and he would rather keep the notes there too.

He doesn't need that folder. With the Claude API's memory tool, which lets Claude save notes outside the conversation, the path Claude gives each note is only a label and not a real place. Kenji's code carries out every memory command, so Kenji decides where each note actually goes. It could be a folder on his disk, or it could be his database. His code simply matches the label `/memories/rules.md` to whichever storage he picks. He should still check every path Claude sends, because a path can lead outside the memory folder.